Strict tool use (`strict: true` on a Claude API tool) can leave a cut-off call in the response. This can happen at a stop sequence, at a refusal or at the context window limit, provided the call matches its schema. A value inside such a call can be incomplete, so run tools only when the stop reason is `tool_use`.